**Creating an external key config with the Claude API**

An external key config records a key held in a KMS provider (AWS, Google Cloud or Azure) and belongs to the caller's organization. To create one through the Claude API, send a POST request with a JSON body to `https://api.anthropic.com/v1/organizations/external_keys`:

```bash
curl https://api.anthropic.com/v1/organizations/external_keys \
    -H 'Content-Type: application/json' \
    -H 'anthropic-version: 2026-10-21' \
    -H "Authorization: Bearer $ANTHROPIC_API_KEY" \
    -d '{
          "provider_config": {
            "kms_arn": "arn:aws:kms:us-east-1:111122223333:key/abcd1234-5678-90ab-cdef-000011112222",
            "type": "aws"
          },
          "user_profile_id": "uprof_01SDCCSbTxrXDpWc1phhtcfK"
        }'
```

1. Set three headers: the JSON content type, the version `2026-10-21`, and a Bearer token carrying your API key.
2. Describe the key inside `provider_config`. For an AWS KMS key, both `type` (set to `"aws"`) and the full ARN in `kms_arn` go in that object.
3. Put `user_profile_id` at the top level of the body, beside `provider_config`. A user profile represents one of your customers, and the example ID begins with `uprof_`. The binding cannot be changed later. Omit the field only for your organization's own key, never for a customer's.
4. Read the result. Success is HTTP 200 with an object whose `type` is `"external_key"`. It holds an `id` such as `ekey_01SDCCSbTxrXDpWc1phhtcfK`, plus `attachment`, `created_at`, `display_name`, `geo`, `provider_config`, `updated_at` and `user_profile_id`. The returned `user_profile_id` repeats the value you sent, here `uprof_01SDCCSbTxrXDpWc1phhtcfK`.